At most 5 sub-skill descriptions, when available, become the SWBAT ("students will be able to") bullets in Section 2 of an English Language Arts lesson plan; they are used directly, and whatever else comes back is thrown away. Their origin is the Learning Commons Knowledge Graph call `find_learning_components_from_standard(caseIdentifierUUID)`, whose argument is the identifier extracted from the chosen standard. The rule belongs to the `k12-lesson-plan-creation` skill in Anthropic's k12-teacher-skills repository.